**Questions about cameras and microphones in the Zoom Video SDK for Web**

The answers below reflect the video-sdk/web skill of the Zoom plugin, a partner-built plugin in Anthropic's knowledge-work-plugins repository. In each one, `stream` is the media stream returned by `client.getMediaStream()` after the join.

**What does `Permission denied` mean when joining?**
The user denied access to the camera or microphone, and the fix is to request permission again. The skill's other two common join errors have unrelated causes. `Invalid signature` comes from an expired or malformed JWT and calls for a new signature. `Session does not exist` appears when the host hasn't started yet, so the app shows a "waiting" message and retries.

**Which calls turn media on and off?**
Video uses `await stream.startVideo()` and `await stream.stopVideo()`. Audio uses `startAudio()` and `stopAudio()`, with `muteAudio()` and `unmuteAudio()` for muting.

**How does a user change to a different headset or webcam?**
The app reads the available hardware with `stream.getCameraList()`, `stream.getMicList()` and `stream.getSpeakerList()`. It then awaits `stream.switchCamera(cameraId)`, `stream.switchMicrophone(micId)` or `stream.switchSpeaker(speakerId)`.

**Can an app draw on the video frames?**
Yes. The `VideoProcessor` class intercepts frames so that they can be modified for custom effects. In the skill's example, a file named `video-processor-worker.js` defines a subclass with a `processFrame(input, output)` method. That method gets a context from `output.getContext('2d')`, copies the frame with `ctx.drawImage(input, 0, 0)`, adds a text overlay with `ctx.fillText('Live', 20, 40)` and returns `true`.